**Q: Can't find `Claude Tag version` anywhere. We're on Team. What am I missing?**

Probably nothing. Team organizations that have a single switch on the Slack page of the Claude Tag admin console, `Enable Claude Tag in Slack`, don't have this setting, and that single switch is what Team plans usually show. Where the setting does exist, it's on a scope's Advanced tab, a scope being the organization-wide Slack page, a workspace or a channel. The available value is `New`, and workspaces and channels also offer `Inherit`, which uses the parent scope's value. Legacy, the earlier Claude in Slack that came before Claude Tag, can no longer be selected for any scope.